Bling MCP, a Claude marketplace plugin that connects a Bling ERP account to Claude, makes two security and governance claims in its listing. First, ERP data remains secure with Bling as the user's single source of truth. Second, authentication requires direct OAuth login, which the listing says strictly respects the user's existing permissions and LGPD privacy standards.